A streamlined cancellation process ended up raising revenue for one company, per an Anthropic case study. Many shoppers who began to cancel noticed they had left items out, and because changing an order was simple, they added products and kept the order, which lifted overall order values. The company was Fellow, and the AI-powered cancellation flow came from Kodif, a support automation platform that uses Claude in Amazon Bedrock.